**Q: I signed in with Google for Vertex AI from the Claude add-in in Excel and ended up on a page with a Copy button. What do I do with it, and is that page keeping my code somewhere?**

A: Click Copy, then paste the value back into the add-in inside Office, as the page instructs. You have reached the OAuth callback page for Claude's Office add-ins, a static page served from `pivot.claude.ai`. It reads two parameters from the URL: `code`, a one-time authorization code, and `state`, a random value the add-in generated before sign-in.

The page isn't keeping anything. It has no server-side logic that stores, forwards or exchanges the code. The add-in performs the exchange after you paste. MCP connector authorization uses the same copy-and-paste step.